**Q: For a device sponsor evaluating an unanticipated adverse device effect, do the 10 working days start once the evaluation is finished?**

They start earlier. Under 21 CFR 812.150(b)(1), quoted in the FDA clinical protocol template of Anthropic's clinical-trial-protocol skill, a sponsor who conducts an evaluation of an unanticipated adverse device effect under 812.46(b) shall report the results within 10 working days after the sponsor first receives notice of the effect. The results go to FDA, to all reviewing Institutional Review Boards (IRBs) and to participating investigators. The obligation can continue afterward: "Thereafter the sponsor shall submit such additional reports concerning the effect as FDA requests."